**Q: I'm writing a data class for whatever comes back after I create an RBAC group with the Claude API. Which fields should it have?**

Model it on the `RBACGroup` object, which `POST /v1/organizations/rbac_groups` returns for Claude Enterprise organizations. It has seven fields:

- `type`: the object type, always `"rbac_group"`
- `id`: the group's ID, a string
- `created_at`: a date-time string for when the group was created
- `name`: the group's name, a string
- `role_ids`: an array of strings or `null`
- `source_type`: `"direct"` or `"scim"`
- `updated_at`: a date-time string for the last update

Make `role_ids` nullable in your class, since `null` is a valid value that signals role data was temporarily unavailable.